**Something doesn't add up. A Claude Managed Agents session paused at its $100 budget, but at our discounted rates we haven't spent anywhere near $100. Did it stop early?**

It stopped on time. A session budget is compared with the session's list cost, meaning its consumption priced at public list rates, and list cost is not your contracted price. A negotiated discount therefore doesn't give the session extra room: the cap is reached when the list-price total reaches it, and the amount you are billed may be lower than that total.

Choose the cap in list-price terms. To let this session continue, change the cap to a value strictly greater than the list cost consumed so far, using the session's reported `usage.list_cost` as your starting point.